`managed-agents-2026-04-01` is the beta header that identifies Claude Managed Agents, a feature whose status is beta. Availability covers the Claude API, Amazon Bedrock, Claude Platform on AWS, and Claude Models on Google Cloud (Anthropic managed). The beta label applies equally on all four, so none of these platforms offers Managed Agents at a status beyond beta.